**Q: I was planning a demo where Claude fills in a form and grabs a screenshot using the Browser Toolset Quickstart's driver. It supports typing and screenshots out of the box, right?**

It supports neither. The example driver in the Browser Toolset Quickstart (anthropics/claude-quickstarts) leaves out screenshots, scrolling, typing, form input, find, tabs, uploads and downloads, console and network reads, and JavaScript execution. Modifier keys on clicks and more than one tab are also missing. So is cleanup after Ctrl-C: in TypeScript the temporary profile directory is left behind. According to the quickstart's README, a production driver needs most of what the example leaves out, and the SDK guide "Running a browser toolset safely" covers each part.